**Q: We've picked our process and built the eval. I figure one more step is giving Claude system access, and ownership can sort itself out later. Anything I'm missing?**

Ownership belongs in that same step. Anthropic's guide "The AI investment firm" calls it "Connect the systems and name the owners." The first half is what you describe: give Claude access to the systems the chosen process touches. The second half is to name an owner for three things: the skill (the written account of how the work is done), the eval (the test built from the team's real work) and the results.

This is the fourth of the guide's five steps, and it comes before moving up a stage when the evals say so.